**`/schedule` missing for an Enterprise member with custom roles**

An Enterprise user may find that `/schedule` is unavailable in Claude Code because of the roles assigned to them. This happens where the organization controls access through custom roles and not one of that user's roles grants the right to use cloud scheduled tasks, a research preview feature. The user should ask an Owner to update one of those roles. The item to add is the scheduled tasks permission, listed under **Remote sessions**.